**Adding one item to a list in a Claude Tag domain entry**

To add a path pattern to a Bundle's allow or block rule without losing the existing patterns, send the complete list, old items plus the new one. Sending only the new item would discard the rest, because a submitted list takes the place of the stored one. Unchanged fields need no resending, whether they sit at the top level or within `match`, the object that selects requests. These rules govern domain entry updates through `POST /domains/{domain_id}` in the Claude Tag API, which is a beta open only to Claude Enterprise organizations.